The EFS opt-in on Claude Models on Google Cloud (Google managed) is its own step. EFS, or Enterprise Frontier Safeguards, is a beta that keeps stored prompts and responses in the organization's own cloud account. Completing Google's enrollment steps doesn't opt a project in, and setting up buckets doesn't either. To use the Cyber Verification Program with EFS there, set up the buckets and then opt the project in, following the setup guide from the Anthropic account team.